**Bringing over some sites and leaving others**

A home cook wants Claude to use her recipe and grocery accounts, which she's already logged in to in Firefox, but she doesn't want her bank or email to come along. Cookie import in Claude Desktop's built-in browser lets her pick site by site:

1. The first time the built-in browser opens, find **Stay signed in to your sites** and select **Import cookies**. After skipping that prompt, open the browser panel's **⋮** menu and select **Import cookies**.
2. Choose a browser to import from.
3. Clear any unwanted site, then confirm.

Every site starts selected, so she must clear the bank and email herself. Banking, email, and sign-in providers are labeled and listed first.

Firefox import works on macOS, Windows, and Linux (beta). On Team and Enterprise plans, an owner can turn off cookie import, which hides the option.